Software installed on an Apple silicon Mac is kept separate from Claude Science code by default, because that code runs in a virtual machine. Moving the code into a sandbox on the Mac itself makes the software usable, with two trade-offs: files have less protection than the virtual machine gives, and added folders become readable but not changeable. The switch is **Run directly on this Mac**, available from Claude desktop app version 19.9903, or on Team and Enterprise plans from 19.28495 once an Owner allows it.